Before the quarterly review, Priya, a revenue analyst at a software reseller, needs open deals filtered to one region, sorted by size, and grouped by owner. Some of the figures live in a custom area her team built themselves, and she is unsure what its fields are called.

The Zoho CRM connector for Claude handles both problems through the capability its marketplace listing calls Insights. Claude can query Zoho CRM's standard modules and custom modules using COQL, the query language named in the listing, with filtering, sorting, grouping, and pagination, which returns long results a page at a time. Claude can also explore modules and field schemas. Priya could first ask Claude to show the fields in the custom module, then ask for the filtered, sorted, and grouped deals.